**We already have an MCP tunnel on Claude Platform. How do I point the setup binary at that one?**

Give `setup init` the tunnel's ID, which has the form `tnl_...`, through the `--tunnel-id` flag or the `TUNNEL_ID` environment variable:

```
docker compose run --rm setup init --tunnel-id tnl_...
```

Supply the required API base URL (`--api-url` or `API_URL`) as well, plus `--output` when outside a Kubernetes pod. The flag has no default. Leave it out and `setup init` creates a new tunnel, with one exception: if the output destination already holds a tunnel ID, a re-run reuses that stored ID. MCP tunnels on Claude Platform are in research preview, and `setup` ships in the `mcp-proxy` image.